**Where web search domain filter changes are recorded**

The allowed and blocked domain filters that the web_search and web_fetch tools share are reported by the Compliance API in a nullable object named `domain_filters`. It can contain `allowed_domains` and `blocked_domains`, each an optional array of strings or null. Next to it sits the boolean `is_enabled`. Together these two fields form the value object of the update for the organization's web search API setting, whose type is `web_search_api_settings`. `GET /v1/compliance/activities` returns that update inside a `ClaudeOrganizationSettingsUpdated` activity.